# Planning note: sizing the seat count for a Claude Enterprise plan

The number of seats on a Claude Enterprise plan is easier to raise than to lower, and the initial count should reflect that.

**The floor.** Enterprise plans require at least 20 seats, so no estimate can start below that number.

**Growing mid-term.** An organization can add seats whenever it needs them during the annual term. The added seats are prorated for what remains of the billing cycle, and the charge is made immediately. A team that expects to hire later in the year can buy those seats when the people arrive.

**Shrinking mid-term.** The rules differ by how the plan is run:

- On a *self-serve* Enterprise plan, seats stay in place for the annual term and can't be removed. Any reduction in the seat count takes effect only at renewal. An organization that needs an exception contacts Anthropic's Sales team to discuss converting to a sales-assisted plan.
- On a *sales-assisted* Enterprise plan, the account manager is the contact for discussing changes to the seat allocation, including removing seats.

**An example.** A company on a self-serve plan has 24 people who need Claude today and may hire 10 more. If it starts with 24 seats, it meets the 20-seat minimum and can add seats at a prorated charge as each hire joins. If it starts with 34 and the hiring stalls, the 10 unused seats can't be removed until renewal unless the company takes the exception route through the Sales team.